`usage.list_cost` appears both on the session and on individual threads in a Claude Managed Agents (beta) multiagent session, where each agent runs in its own thread. The session-level value is authoritative. Per-thread values do not sum to it, for two reasons: the session figure additionally includes session running time, and each figure is rounded independently.